On Google Cloud, fine-grained tool streaming is reachable through the Messages API for all models. Claude Models on Google Cloud comes in an Anthropic managed version and a Google managed version, and the feature is listed as Available on each. Its job is to deliver a tool's input as Claude generates it, bypassing server-side buffering and JSON validation. The client accumulates the `partial_json` fragments and must be prepared for a final string that is incomplete or invalid.